**Retiring an old agent while keeping its deployments**

*Hi all, fairly new to the Anthropic Terraform provider. We want to retire an agent, but its deployments have to carry on under a new one. Some of them set a version. What do I change, and when?*

Use two separate applies, because destroying or replacing an agent permanently archives all of its deployments.

In the first apply:

1. Add a resource block for the new agent.
2. Point each deployment's `agent` argument at the new agent. Where that argument sets `version`, as some of yours do, update it as well.
3. Turn off deletion protection on the old agent.

Wait for that apply to succeed. Then, for the second apply, delete the old agent's resource block and apply again.